Two parallel transcripts sit in the database of a wedding-planning assistant, one for Claude Sonnet 5.5 and one for Claude Opus 5.5. A sync job copies text between them and scrubs the reasoning whenever the app changes models.

None of that machinery is needed on the Claude API. To switch models partway through a conversation that contains thinking blocks (reasoning returned from earlier turns), change the model ID, for example from `claude-sonnet-5-5` to `claude-opus-5-5`, and send the same complete conversation. Leave the thinking in, and keep a single history for all models.

Preserved thinking handles the sorting. A block that the new model can't use is dropped for that request, unbilled and without an error. Scrubbing does harm, since a switch loses reasoning permanently only when the code removes it. Keep `system`, `tools` and earlier messages unchanged during the switch.